A gateway operator wants to recognize Anthropic's trace deliveries in his logs, so he tries giving them a custom `user-agent` header. It is rejected. He tries `user_agent` with an underscore, and that is rejected as well.

Both attempts hit the reserved-name rule for `headers_wo`, the map of request headers on the Anthropic Terraform provider's `anthropic_beta_telemetry_destination` resource. Reserved header names are rejected. Examples are `host`, `cookie` and `user-agent`, along with names that start with `content-`, `proxy-`, `x-forwarded-` or `anthropic-`. These are examples, so other names may be reserved too.

The underscore didn't help because, for this check, `_` in a name counts as `-`. That makes `user_agent` the same as `user-agent`, and a name starting with `anthropic_` the same as one starting with `anthropic-`. He needs a header name that isn't reserved.